**Planning to run Claude Opus 5.6 through the Messages API on Amazon Bedrock. Can it produce on-demand summaries there?**

Claude Opus 5.6 isn't among the supported models on that API. On-demand compaction, the beta feature (`compact-2026-09-04`) where your application asks Claude to summarize a conversation with the `compaction` parameter, covers these models on Amazon Bedrock's Messages API:

- Claude Fable 5.1 and 5
- Claude Mythos 5.1 and 5
- Claude Opus 5.5, 5, 4.8 and 4.7
- Claude Sonnet 5.5 and 5
- Claude Haiku 5.5

The newest Opus model on that list is Claude Opus 5.5. If you need Claude Opus 5.6 on Bedrock, the separate `bedrock-runtime` offering lists it, in beta through the InvokeModel API.